# Do you need a separate test app for Linked billing?

Linked billing, a beta feature of Claude Platform OAuth on the Claude API, lets your customers pay for the Claude usage in your product through their own Claude organization. Your product is registered as an OAuth app in the Claude Console, and a customer who links gets a connection to that app. One early decision is where you try out the linking flow.

**Option 1: use the production app.** Every new app starts in testing. You can therefore try linking with the app that you plan to launch and its test users, with no second registration.

**Option 2: register a second app for testing.** This is allowed and optional. Apps don't share state: connections, test users, status, and the operator service account (the non-human account that bills linked customers) all belong to one app. A test app needs its own operator service account, and connections made there don't work with production.

**What holds under either option.** Pick one production app for Linked billing and keep it for as long as you offer the feature. A customer's connection works only with the app that the customer linked, so a replacement app can't use it.

**A timing trap while experimenting.** Each pushed authorization request, which is how you ask `auth.claude.com` for scopes, is checked against the app's scopes. Asking for a scope that the app doesn't have gets `invalid_scope`. The same error appears for a few minutes after you edit scopes, because the change hasn't reached `auth.claude.com` yet. If you just turned on **Offline access** and a request for `offline_access` is refused, wait and send the request again.